A touring musician had let several bandmates text her assistant. For now she wants their messages to stop reaching it, while she keeps sending it her own notes from her phone.

The iMessage channel plugin for Claude Code (`imessage@claude-plugins-official`) has a DM policy, the rule that decides which direct messages reach the assistant. One of its values is `disabled`, which drops every message except self-chat. Self-chat means texting yourself from any device signed into your Apple ID, and it always bypasses the access gate.

Under `disabled`, her bandmates' texts are dropped and her own still arrive. Policy changes are made through `/imessage:access`, and afterwards `/imessage:configure` shows the current DM policy along with a one-line explanation of what it means.